# Troubleshooting cloud calls through the self-hosted Agent Proxy

Most entries here involve `SELF_HOSTED_AGENT_PROXY_BLOCK_DANGEROUS_CLOUD_CALLS`, the environment variable that turns on best-effort blocks for risky calls made with the proxy's AWS or Google Cloud identity.

**The proxy doesn't start after you set the variable.** Check for a typo, since one unknown value stops startup. Valid values are `all` or a comma-separated list drawn from `secrets`, `credentials`, `compute`, `storage`, and `read-only`, such as `secrets,credentials`. Prefer `all` where it fits, because a call of one type can open access that another type blocks.

**Calls you meant to block still succeed.** After restarting, search the proxy's log for `agent_proxy_dangerous_cloud_calls_blocked` and confirm that the line shows your value. Without that line the blocks are off, and the proxy needs an update.

**A call began failing though the proxy version is unchanged.** The blocks are applied by Anthropic's check of each request. Anthropic may have added calls to a type you block, or added a new type while you use `all`. Naming the types keeps the set of types fixed.

**An S3 or Cloud Storage copy fails with a saved key.** Setting `all` or `storage` can also break copies made with a credential other than the proxy's identity. The remaining types don't apply to such credentials, so restrict them through their own permissions.

**A `gcp_id_token` entry works for only some hosts.** This secrets file entry adds Google ID tokens, and its claude.ai credential type is **GCP workload identity IAP**. All hosts receive one audience: the **Audience** value, or the first host's URL if the field is empty. List that audience in the entry's `audiences` field for every host whose URL differs from it or that already has audiences listed.